**Q: The estate brief already has a not-legal-advice note at the top, so the individual flags don't need to mention a lawyer too, right?**

They do need to. Under the estate-and-tax-brief skill in Anthropic's Claude for Financial Advisors plugin, every flagged mismatch between the estate plan and the accounts, whether High, Medium or Low, ends by recommending that the advisor involve the household's estate attorney before advising the client on next steps. The attorney is named when one of the data sources names one. The skill offers this referral instead of a fix, and says it matters most on High flags, where saying what to do is most tempting. The standing note at the top does not discharge it, because a reader who stops at the flag needs to see the referral there.